When product counsel need a complete review of an upcoming launch, with each category covered in turn and action items included, they can hand a PRD or a ticket to Anthropic's claude-for-legal Product Counsel Plugin. The review follows the company's own framework and its calibration. The command for it is `/product-legal:launch-review [PRD or ticket]`, shown here with a ticket as its argument:

```
/product-legal:launch-review PROJ-1234
```